**Response schema for a Claude Code prompt hook**

The response schema defines the JSON that the evaluating model must return for a Claude Code hook with `type: "prompt"`. It has three fields. `ok` is a boolean carrying the decision. `reason` explains the decision and is required whenever `ok` is `false`. `impossible` is an optional boolean.

```json
{
  "ok": true | false,
  "reason": "Explanation for the decision",
  "impossible": true | false
}
```